`ANTHROPIC_PROFILE` is an environment variable that names a profile for the Anthropic CLI (`ant`), but it is weaker than the `--profile` flag. With the variable, `ANTHROPIC_API_KEY`, `ANTHROPIC_AUTH_TOKEN` and `ANTHROPIC_BASE_URL` still win. The flag, from `ant` 2.17.0, makes a request ignore those three. One command is an exception: `ant beta:worker` ignores `--profile`.